A single red-or-green light is all the monitoring a tide-forecast newsletter has for its writing agent. When it turns red, nobody can tell whether jobs are piling up, stuck or unattended.

Self-hosted Claude Managed Agents (beta) separates those questions. `GET /v1/environments/{environment_id}/work/stats` returns a `work_queue_stats` object:

```json
{
  "type": "work_queue_stats",
  "depth": 0,
  "pending": 0,
  "oldest_queued_at": null,
  "workers_polling": 0
}
```

Each field can replace part of the light. `depth` counts items waiting to be claimed, which suits backlog alerts and scaling the fleet of workers (the processes that claim items). `pending` counts items claimed but not yet acknowledged, and a sustained non-zero value points to a stalled worker. `oldest_queued_at` shows how long the oldest item has waited. `workers_polling` counts workers that polled in the last 30 seconds and drives the liveness alert.